Looking at usage reports, the developer of a travel booking assistant notices that much of what Claude 3.7 Sonnet writes goes into calling his flight and hotel lookup functions. He asks whether those calls could take up less output.

Token-efficient tool use, which Anthropic announced in beta on March 13, 2025 for Claude 3.7 Sonnet, targeted that cost. Tool use is Claude's ability to interact with external client-side tools and functions, and the update let Claude 3.7 Sonnet call those tools in a token-efficient manner. Anthropic said it reduced output token consumption by up to 70%. That figure was the upper end: Anthropic reported that, on average, early users had seen a reduction of 14%. The developer should keep both numbers in mind when estimating what his own assistant might save.